# How to answer an MCP elicitation request in Claude Code

Elicitation is the way a Model Context Protocol (MCP) server asks you for structured input in the middle of a task, when it needs information that it can't obtain by itself. You don't set anything up: the dialog appears automatically when a server requests it.

## In the terminal

Claude Code displays an interactive dialog and passes your response back to the server. What you do depends on the mode that the server chose.

1. **Form mode.** The dialog holds fields that the server defined, for example a project name and a due date. Fill them in and submit.
2. **URL mode.** Claude Code asks whether to open a link in your browser. Servers choose this mode for a flow that finishes outside the terminal, such as sign-in.

## In a cloud session

If the request shows up as a card at claude.ai/code or in the **Code** tab of the Desktop app, respond on the card.

1. For a form, complete the fields and click **Submit**.
2. For a link, click **Open link**, finish the flow that opens, return to the card, and click **I’m done, continue**.
3. To refuse either kind of request, click **Decline**.

Claude continues once the server responds.

## Without a dialog

To have requests answered automatically, use Claude Code's `Elicitation` hook. It responds to elicitation requests so that no dialog is shown.